Two things look convenient to the platform engineer at a regional bus company. Her deploy user already has managed policies attached, and a ready-made role exists in a sister team's AWS account. She hopes that is enough to get a timetable-checking agent running every night.

Neither shortcut works for scheduled deployments, the beta feature of Claude Managed Agents that starts sessions on a cron schedule. On Claude Platform on AWS, every run creates its session as the IAM role in the agent's `execution_identity`. The IAM principal that sets that role on the agent needs `iam:PassRole` on the role, and no managed policy grants `iam:PassRole`, so she has to grant it to the deploy user separately. The role must also be in the same AWS account, which rules out the sister team's role.